**Q: Skimming the tool list for the OKX plugin, I saw "dca" and "dcd". I figured one was a typo for the other. Is it?**

They are two separate sets of tools. OKX-Global-ATK-Simple, the Claude marketplace plugin that offers read-only access to the OKX exchange, lists three tools with the `dca_` prefix:

- `dca_get_order_details`
- `dca_get_orders`
- `dca_get_sub_orders`

It also lists four with the `dcd_` prefix:

- `dcd_get_currency_pairs`
- `dcd_get_order_state`
- `dcd_get_orders`
- `dcd_get_products`

The easiest pair to confuse is `dca_get_orders` and `dcd_get_orders`, since the names differ by a single letter and both appear in the plugin's tool list.